To manage pairing, allowlists or policy for the Telegram messaging bridge in Claude Code, a user works through one command. The Telegram plugin, found in the Claude plugin marketplace, has access control built in, and all three of those settings are managed with the following command:

```
/telegram:access
```